**One response shape, two meanings: deferred tools and paused code on the Claude API**

Consider a Claude API response that holds a client `tool_use` block beside a `server_tool_use` block with no result. A client tool is one that your code runs and that yields a `tool_use` block, whether you defined it or it follows an Anthropic schema, as the Bash tool does. A `server_tool_use` block records a call to a tool that Anthropic runs. The API adds no marker for the unfinished state. You find it by noticing that the server block's `id` has no matching result block, and the same holds for `mcp_tool_use` blocks from the MCP connector.

In the ordinary case, Claude called both tools directly and the server tool has not begun. Your `tool_result` blocks are attached to the open assistant turn, the deferred tool runs, and the following response starts with the result block for that `id`.

Programmatic tool calling changes the reading. There, the client call originates in code running inside the `code_execution` tool, and the `caller` field on the `tool_use` block names the `code_execution` block responsible. That code is already underway and is paused until your results arrive. Sending them resumes the execution; nothing new is started.

The user message you send is identical in both situations: `tool_result` blocks only. Programmatic tool calling differs in two respects:

- The request also passes back the `id` from the response's `container` field.
- The result block for `code_execution` appears only when the code completes. Several rounds of tool results may pass first, so its absence from the next response does not signal a fault.